At a university research institute, two people hold Owner status for Claude, and both are away at a conference. A billing question sits unanswered until they return. The operations director wonders whether the only remedy is to appoint more Owners, which would spread full control more widely than she likes.

Anthropic addresses both halves of this problem with admin permissions in custom roles on Claude Enterprise plans. These permissions give a member access to a specific administrative area, like billing or privacy, without making that person an Owner. Anthropic's stated reason is that "fewer people need the keys to everything, and work doesn't have to wait on the few who hold them."

For the director, the practical step is to edit a custom role in Organization settings > Roles so that a colleague has access to billing while the two Owners remain the only Owners.